**Q: I never configured an AWS Region for self-hosted Claude Managed Agents on Bedrock. How does the server choose one, and does the same work on Google Cloud?**

With the `bedrock` provider and no `inference.region`, the server uses whichever Region the AWS SDK's default chain finds. To name the Region yourself, set `inference.region`, whose environment variable is `CMA_INFERENCE__REGION`.

Google Cloud has no such fallback. With the `vertex` provider, `inference.region` is required, and it holds the location in Google Cloud's Agent Platform rather than an AWS Region. The setting has no default value, and it applies only to those two providers, so `anthropic`, `foundry`, and `gateway` don't use it.